Sales managers at Ines's company keep forgetting to approve her coaching bot when it joins a call, and it sits idle waiting for them. She wants it to arrive already allowed to capture.

The Windows Meeting SDK guide in the Zoom plugin for Claude describes an advanced option for this: an OAuth app privilege token, which lets an app skip requesting permission from the host. For Raw Recording, the method that relies on local recording permission, there are three steps:

1. The OAuth app requests the scope `Meeting_token:read:admin:local_recording` (admin) or `Meeting_token:read:local_recording` (user).
2. It calls the REST API:

```
GET /meetings/{meetingId}/jointoken/local_recording
```

3. It passes the token to the SDK through the `app_privilege_token` join parameter.

The token replaces the host's approval only. The meeting must still have local recording enabled.